**Worked example: a two-request research and charting task on the Claude API**

A developer wants Claude to gather figures from the web, save them to a file, and chart them in a follow-up request. One of the pages involved updates every few minutes.

The first request declares three server-side tools:

```json
{
  "tools": [
    { "type": "web_search_20260318", "name": "web_search" },
    { "type": "web_fetch_20260318", "name": "web_fetch", "use_cache": false },
    { "type": "code_execution_20260120", "name": "code_execution" }
  ]
}
```

For the web tools, these entries are the whole integration. Claude issues the queries, retrieves the pages and processes what it finds, with no client code in between. The `use_cache: false` setting, accepted from `web_fetch_20260309` onward, bypasses the fetch cache. It is justified here because the page changes quickly; a user asking for fresh content is the other case that warrants it.

Code execution is listed because file processing and visualization are the application's own needs. The version matters: next to web tools dated `_20260209` or later, anything older than `code_execution_20260120` is rejected by the API.

When the response arrives, text and tool blocks are interleaved. The developer displays the `text` blocks, where Claude explains itself, and logs the `server_tool_use` blocks, which record what Claude is doing.

For the chart, the developer extracts `container.id` from that response and passes it to the second request. The container is reused, so the saved file is still there. Had the task used programmatic tool calling, where a script in the container invokes tools, Python variables would have carried over too.